Three Claude plugins at a game studio share one style guide, so each plugin folder holds a link pointing at the master copy. The packaging script preserves those links and picks the zip tool's most aggressive compression method. Publishing through the Claude Enterprise Plugins API then fails with `400`.

Two archive rules can be at fault. Symbolic links are not allowed in an uploaded archive, so the script should copy the real style guide into each plugin. Compression must be DEFLATE or STORE; any other method has to be switched off. Encryption is ruled out as well.

While reworking the script, the studio should also look for nested bundles. No file in the upload may have a name ending in `.zip`. Packaged MCP servers, with the `.mcpb` or `.dxt` extension, can stay. The same rules cover new plugins and new versions.